Aisha's team ships one C++ codebase to customers running different releases of Zoom's Linux library. Newer releases offer a token-based way to join that older ones lack, and she needs the build to switch it on only where it exists.

The Zoom plugin's guide for the Meeting SDK on Linux handles this with version detection at compile time. It compares the `ZOOM_SDK_VERSION` macro with 51500, which stands for v5.15.0, and defines a flag for using the OBF token, one of the credentials a bot can join with:

```cpp
// Version detection at compile time
#if ZOOM_SDK_VERSION >= 51500  // v5.15.0
    #define USE_OBF_TOKEN
#endif
```

Builds against v5.15.0 or later get `USE_OBF_TOKEN` defined, and earlier builds do not. The plugin is partner-built and is kept in anthropics/knowledge-work-plugins.